**My teammate says turning on Claude's MCP connector means giving up every other beta we use, since "you only get one header." Is he right?**

He has half of it. The limit of one covers the MCP connector's own beta headers, the ones whose names begin with `mcp-client`. Each of those selects a different version of the connector, the beta feature that links the Messages API to remote Model Context Protocol servers. You pick one of them, and it has to be one that your platform accepts.

Beta headers for other features are a separate matter. Send whichever ones you need alongside your chosen MCP header, separated by commas in `anthropic-beta`. Your existing betas stay in the request, and one `mcp-client` name joins them.